An issued token stays bound to its original workspace even when the profile that holds it is edited to point somewhere else. The Claude Platform `ant` CLI keeps these two things apart: a profile (a named sign-in) has its settings in `configs/<profile>.json` and its credentials in `credentials/<profile>.json`. The edit in question is `ant profile set workspace_id`, which records the new workspace ID in the config without rebinding credentials. To get a token for that workspace, sign in once more under the same profile with `ant auth login`.